**Which password connects Gmail to Anthropic's email demo**

Gmail requires an App Password instead of the regular account password when Anthropic's Email Agent Demo, a Claude Code SDK sample email client, connects over IMAP. An App Password is 16 characters long and is generated from the user's Google account. Because the demo stores it as plain text, run the application only on a personal machine. The generated value goes into `.env` under the variable `EMAIL_PASSWORD`:

```env
EMAIL_PASSWORD=your-16-char-app-password
```